Three different error labels show up on the dashboard of a meeting-notes assistant, and its developer opens three tickets. All three conversations went through one function, which condenses the early discussion into a summary and keeps recent turns word for word.

It is one bug. On the Claude API, the preserved-thinking prefix check verifies that the history before a replayed `thinking` block has not changed, and a diagnosis header names the break with a pattern word and a kind. For summary-plus-tail compaction, the word depends on how much was removed: the same code path can yield `tail_kept`, `compaction_summary`, or `unknown` with `kind=blocks_replaced`. An alert keyed to one word will miss cases. The developer should group by kind (`blocks_removed` or `blocks_replaced`) and confirm with the attribution lines from the `prefix_diff.py` script, such as `messages[i..j] removed` or `messages[i..j] replaced by 1 message(s)`.